**Review notes: equity lines, operating cash flow lines and three reclassifications**

A reviewer checking draft statements against the `financial-statements` skill, from the finance plugin in Anthropic's knowledge-work-plugins GitHub repository, can compare them with three parts of its reference material.

The first check is stockholders' equity on the balance sheet. The skill's format has five lines there: common stock, additional paid-in capital, retained earnings (accumulated deficit), accumulated other comprehensive income (loss) and treasury stock. After the equity total, the statement ends with total liabilities and stockholders' equity.

The second check is operating activities in the indirect-method cash flow format, which starts from net income and adjusts for non-cash items:

```
Net income (loss)
Adjustments to reconcile net income to net cash from operations:
  Depreciation and amortization
  Stock-based compensation
  Amortization of debt issuance costs
  Deferred income taxes
  Loss (gain) on disposal of assets
  Impairment charges
  Other non-cash items
```

Below these adjustments come the changes in operating assets and liabilities. Accounts receivable, inventory, and prepaid expenses and other assets are listed first, then accounts payable, accrued liabilities, deferred revenue and other liabilities.

The third check covers the last three entries on the skill's list of six reclassifications. Results of discontinued operations should have been moved to a separate line item. For equity method investments, the share of investee income or loss should have been recorded. Transactions should also be properly classified by operating segment.

Matching these formats does not replace professional review. The skill states that it does not provide financial advice and that qualified financial professionals should review all statements before use in reporting or filings.